Logging in MCP is structured and level-aware, and the client can filter messages by level. The `build-mcp-server` skill's server-capabilities reference describes it as better than stderr for remote servers. To use it, the server declares `logging: {}`. The reference's table of client support lists no requirement on the client for this feature, and it gives stderr as the fallback.